To keep an experiment affordable, the maker of a fantasy-football recap generator set a ceiling on what one workspace may spend on the Claude API. She then wrote an alert that fires on HTTP 429, assuming that any usage ceiling reports itself that way. The ceiling was reached, the recaps stopped, and the alert stayed silent.

When usage reaches an organization or workspace spend limit that you set yourself, the Claude API returns a 400, the status it also uses for `invalid_request_error` problems with a request's format or content. Her alert needs to watch 400 responses and read the error message to see whether it names a problem with the request.

One exception applies: spend limits on the Claude Code workspace can return a 429 instead. An alert that covers Claude Code usage as well should inspect both statuses.